New to his team, a junior developer named Samuel finds that a hook runs in his Claude Code sessions, and he wants to adjust it. He searched settings.json and could not find it, so he does not know where it is defined.

The `/hooks` command answers this better since Claude Code 2.1.281. A hook's detail screen now says what kind of hook it is and where to change it. Earlier, that screen always pointed at settings.json. Samuel opens `/hooks`, goes to the detail screen for the hook in question, and reads its kind and the place to edit it. The same release also rewrote the hooks-disabled, safe mode and managed-hooks-only notices so that each says what is happening in one plain sentence.